**The Risk Assessment Document**

The Risk Assessment Document is the deliverable that Claude produces under the risk assessment skill in Anthropic's Bio-Research plugin. It runs to 2 pages. Page 1 holds the Assumption Analysis Table, which lists a research project's assumptions, together with a risk profile summary. Page 2 is the Risk Mitigation Plan, which addresses the highest-risk assumptions.